**I'm new to this codebase and it uses a really old copy of @anthropic's TypeScript library. Did the typings for streaming calls ever get attention that early on?**

They did. In the Anthropic TypeScript SDK (anthropic-sdk-typescript), version 0.6.0, released on 2023-08-12, improved the types of the streaming params, which are the TypeScript type definitions for the parameters you pass when making a streaming request. It was listed as a types change. A follow-up came soon after, when version 0.6.1 on 2023-08-23 removed a footgun with streaming params in the types. Check the version your project installs, since anything older than 0.6.0 has neither of those two changes.